When a subpoena arrives, counsel using Anthropic's `litigation-legal` plugin (claude-for-legal repository) can have it classified and analyzed for scope, burden and privilege, ending with an objections framework and a compliance plan; the skill for this is `subpoena-triage`. An inbound demand calls for different work, namely a read on merit, a look at the options and a cross-check against the matter portfolio, and that goes to `demand-received`. A lawyer reviews and verifies what either skill produces.